# Anatomy of one turn: following a Claude spreadsheet agent from request to tool run

An agent built on the Claude API edits spreadsheets through a user-defined tool, meaning a tool that the application defines and runs itself. A person types a request and watches the screen. Thinking is on. The turn passes through five stages, and each offers a different way to occupy the wait.

1. **The request goes out.** It is streamed, because someone is waiting to read the result. Streaming means that reading can begin with the first visible output, not after the last.
2. **The model thinks.** Streaming alone may show nothing here, and the blank can last seconds. The `display` field on the thinking configuration governs what the stream carries during this phase.
3. **The model writes a long tool input.** With eager input streaming (documented as fine-grained tool streaming) enabled for the editing tool, the application can preview the proposed cell changes while the model is still writing them. The preview stays within actions that can be undone: highlighting cells in a draft view fits that limit, while emailing the finished sheet to a colleague does not.
4. **The input ends.** An eagerly streamed input can be invalid JSON, so the application deals with that possibility before it executes the edit.
5. **The tool runs.** A status line naming the current tool tells the person what is happening. The application produces this line itself, so it fills the gap without relying on any `display` value.

Final text follows once the loop finishes, streamed like the rest.